# Preflight checklist: Claude Opus 5.6 on Amazon Bedrock with the `ant` CLI

Work through these items in order before sending a first request to Claude Opus 5.6 on Amazon Bedrock's `bedrock-runtime` endpoint with `ant`, Anthropic's command-line tool.

**1. Data retention.** Claude Opus 5.6 is a Covered Model. Covered Models require 30-day data retention unless you qualify to use them with zero data retention. Make sure that you meet this requirement before the first call. If retention is off and your account isn't confirmed for zero data retention, Bedrock rejects requests to this model.

**2. A callable ID.** An inference profile ID is a routing prefix, a period and the base model ID. Print the IDs that you can call from your region, substituting it for `us-west-2`:

```bash
aws bedrock list-inference-profiles --region us-west-2
```

**3. A clean environment.** The latest `ant` targets `bedrock-runtime` when you set `ANTHROPIC_BEDROCK_REGION` or pass `--bedrock-region`. Several settings outrank the region and can divert the request, so leave them unset:

- `ANTHROPIC_API_KEY` and `ANTHROPIC_AUTH_TOKEN`
- an `ant` profile chosen with `--profile` or `ANTHROPIC_PROFILE`
- Workload Identity Federation variables
- settings for other cloud platforms

**4. Credentials.** The signature comes from the default AWS credential chain. The exception is when `AWS_BEARER_TOKEN_BEDROCK` is set.

**5. Confirmation.** Run the status command with the region setting that you plan to use, and look for `(active)` on the `Bedrock` row:

```bash
ANTHROPIC_BEDROCK_REGION=us-west-2 ant auth status
```

**6. The request.**

```bash
ANTHROPIC_BEDROCK_REGION=us-west-2 ant messages create \
  --model global.anthropic.claude-opus-5-6 \
  --max-tokens 1024 \
  --message '{role: user, content: "Hello, world"}'
```